# How to start and close out the launch-your-agent skill

launch-your-agent is a Claude Code skill from Anthropic for building an agent on Claude Managed Agents. These steps take you from an empty terminal to a status recap.

**1. Check what you need.** Claude Code must be installed and you must be signed in. You also need an Anthropic API key for your own account, but you do not have to prepare it beforehand. You create it during the flow at platform.claude.com → API keys. The key goes into a local `.env` file and never into the chat. According to the README, runs cost cents.

**2. Clone the repository and open Claude Code inside it.**

```bash
git clone https://github.com/anthropics/launch-your-agent.git
cd launch-your-agent
claude
```

There is nothing to install. When Claude Code runs inside this folder, it picks up the skills in `.claude/skills/` automatically.

**3. Invoke the skill.** Type:

```
/launch-your-agent
```

**4. Look in your Console afterwards.** You walk away with a live managed agent there, made up of an agent, an environment and a graded run. A scheduled deployment is added if your task recurs.

**5. Close out.** When you are done, or at any later time, type:

```
/wrap-up
```

This companion skill, stored in `.claude/skills/wrap-up/`, serves as an explicit close-out or status check for a built agent. It does three things: it refreshes the overview page, recaps every primitive (managed-agent building block) you now own, and suggests the next 1–2 upgrades.